The Safety Cases API, covered by Claude Compliance API error handling, returns 403 errors whose fix depends on what was requested. For Safety Cases themselves, a Console Admin API key created before that API was available to the organization gets a 403, and the fix is to create a Console Admin API key while the API is available. For a flagged message read, a 403 can have other causes and carry other messages.